The first line of `change.md` is what the claude-api skill's eval report builder falls back on when a variant of a Claude app has no separate summary file. Developers who prefer structured fields can add that file to the variant directory, although nothing requires it. It has a `description`, a `label`, a `suspicious` key and a `target`. The value of `target` is limited to these choices:

```text
"system_prompt" | "skill" | "tools" | "code"
```

This optional file is called `summary.json`.